Engineering work has stalled on a spreadsheet-formula copilot sold to small businesses. The developer wants to start tagging each Claude request with the customer it belongs to, but the ticket is marked blocked until an admin accepts Anthropic's terms for the no-storage option.

The block can be lifted. On Claude Platform, you can create user profiles and send their IDs on requests without accepting the terms for offering zero data retention (ZDR) to end customers. The developer can create the profiles and add a user profile ID to requests now.

The terms matter for ZDR itself. To offer it in promptable offerings, a company must accept them and check which end customers are eligible, and it completes those steps before offering an end customer ZDR. Having user profiles doesn't make an end customer eligible, and ZDR doesn't cover the user profiles themselves.